The prompt handler on a veterinary supplier's approval server has never thrown an error, yet it has stopped receiving staff prompts from Claude. The only recent change was a new, buggy route for uploaded documents, which the developer assumed could fail without affecting anything else.

Inference hooks, available to Claude Enterprise organizations, send prompts, tool calls and (with file checks, in beta) uploaded files to the organization's AI security server for a verdict. All of these share one circuit breaker, the mechanism that stops enforcement after sustained failures attributable to the server. A failed file check counts toward it just as a failed prompt or tool call check does, and a trip halts checks of every kind.

The broken upload route therefore took prompt and tool call inspection down with it. The developer repairs that route, then turns **Enforce verdicts** back on to reset the breaker.